**Q: I've got `zoom_events_hubs:read`, so the write scope must be the same name with `write` swapped in, yes?**

No, the spelling changes. As listed in the classic OAuth scopes reference of the Zoom plugin in Anthropic's knowledge-work-plugins repository, the Zoom Events hub write scopes use the singular "hub" and the read scopes use the plural "hubs":

```
zoom_events_hub:write
zoom_events_hub:write:admin
zoom_events_hubs:read
zoom_events_hubs:read:admin
```

The two write scopes cover creating a new hub host and removing a hub host. The two read scopes, both described as "View all hubs information", cover List hubs, List hub Hosts and List hub videos.